Rafael's Model Context Protocol (MCP) server compares weather across cities. The client's model asked for three lookups at once. His loop ran the first one, sent back that single answer and planned to handle the other two later.

That history breaks a rule in SEP-1577, the MCP proposal created on 2025-09-30 that added tools to sampling. In a `sampling/createMessage` request, `CreateMessageRequest.messages` MUST balance any "assistant" message containing a `ToolUseContent` (with `id: $id1`) with a "user" message containing a `ToolResultContent` that references the same id (`tool_result_id: $id1` in the SEP's wording). This is a requirement for Claude API implementation, where parallel tool calls must all be responded to in one go.

Rafael should run all three lookups and return a matching result for each id before sampling again. The current MCP specification has the authoritative field names.